Slow replies keep freezing the kiosk at a museum, where visitors ask Claude about the exhibits. The PHP backend already has `'timeout' => 5.0` among its request options, yet some calls run well past five seconds.

That option is the problem. The Claude API PHP SDK doesn't enforce `'timeout'`, so setting it alone does nothing. The limit has to live on the HTTP client that carries the request, which the SDK takes under the `'transporter'` key of `requestOptions:`. With Guzzle, the value is in seconds:

```php
use Anthropic\Client;
use GuzzleHttp\Client as GuzzleClient;

$client = new Client(requestOptions: [
    'transporter' => new GuzzleClient(['timeout' => 5.0]),
    'maxRetries' => 2,
]);
```

Here `GuzzleClient` is an alias for `GuzzleHttp\Client`, and 2 is the default for `maxRetries`. Because a timed-out attempt is retried, a visitor can still wait longer than five seconds in total.